A developer on an internal tools team has built an MCP server for the company's ticket system, protected by Microsoft Entra ID. It is distributed as a managed MCP server in Claude Desktop on 3P. Colleagues grumble about being sent to a browser to connect, and he wants them to pick their work account in a system dialog.

The OS identity broker, the operating system's own Microsoft sign-in component on Windows and macOS, does this. In the server's entry he sets `authFlow` to `broker` inside the `oauth` object. That same `oauth` object must also set three more fields: `tenantId`, `clientId` and `scope`. The Entra ID app registration needs public client flows allowed and the broker redirect URIs added. On Linux, or on a device where the broker is unavailable, a managed MCP server falls back to the system browser.